Every morning Beatriz, a technical writer, starts Claude Code and sees that her chosen model `is restricted by your organization's settings` and that another is being used. She opens the `/model` picker to reselect her old favorite, and it isn't listed.

The picker hides models that the organization restricts, so it shows only what she is allowed to choose. The notice recurs because the restricted model is still configured somewhere. She should remove or update the value wherever it was set:

- the `--model` flag
- `ANTHROPIC_MODEL`
- the `model` field of a settings file
- the `model` frontmatter of a subagent, skill, or command

If Beatriz needs the restricted model for her work, she has to ask her organization admin to enable it.